**Q: What does the grader actually send back in the Claude Cookbook's RAG evaluation? I need to know what to parse.**

In the Claude Cookbook guide "Retrieval augmented generation" (published July 2, 2024), the end-to-end evaluation has a judge model compare two texts for each question. One is the Generated Answer from the RAG pipeline, and the other is a reference called the Correct Answer. The recorded run used Claude 3 Haiku to generate and Claude 3.5 Sonnet to judge.

The judge replies inside `<content>` tags, with its reasoning first and its verdict second:

```xml
<content>
<explanation>The Generated Answer is correct. ...</explanation>
<is_correct>true</is_correct>
</content>
```

A failing answer gets `<is_correct>false</is_correct>` instead. Read `<is_correct>` for the pass or fail result and `<explanation>` for the reason behind it.